Rates derived from Anthropic's Usage and Cost Analytics API, by dividing `/cost` amounts by `/usage` token counts, come with two limits. The first concerns seat-based Claude Enterprise plans: there, both endpoints reflect usage credits only, so if rates can't be derived, they are requested from the account's owner. The second concerns long context pricing, the Pricing page's term for Claude models whose prices change with prompt length. For such a model, the derived rate is checked against the Pricing page before it is used.